An internal auditor at a university is compiling an inventory of every outside connection that staff can use from Claude, and his template asks for the exact name of each tool a connection exposes. He reaches the entry for the link to Workday.

The Claude marketplace page for Sana from Workday, the connector that brings Workday agents, data and actions into Claude, lists four tools:

```
get_workday_plugin_run_status
send_a2ui_action_to_workday_plugin
send_action_to_workday_plugin
send_query_to_workday_plugin
```

He copies the four names character for character, underscores included. Three of them begin with `send_` and one with `get_`, and two look alike at a glance, so he checks that `send_a2ui_action_to_workday_plugin` and `send_action_to_workday_plugin` appear as separate entries.